**Google Cloud audit log entry for a Claude Tag escalation**

The audit log entry is the record to include when you escalate a Google Cloud identity connection problem in Claude Tag federated agent access to your Anthropic account team. In Cloud Audit Logs, the Security Token Service API entry covers the token exchange, and the IAM Service Account Credentials API entry covers impersonation if you named a service account. Both are Data Access audit logs, which Google keeps off by default, and Google doesn't log every refused exchange. Never send a token itself.